**Our automation updates most federation issuers without trouble, but one keeps failing. What's different about it?**

Look at the rules that issuer backs. In the Claude Admin API for Workload Identity Federation (WIF), an OAuth caller cannot update an issuer if it backs a rule whose `oauth_scope` is something other than `workspace:developer` or `workspace:inference`. A rule with `org:admin`, such as the one that bootstraps your automation, falls outside those two values.

The route is `/v1/organizations/federation_issuers/{issuer_id}`: `GET` reads a single issuer and `POST` updates it. To see which rules use the issuer, filter in Python:

```python
client = anthropic.Anthropic()

rules = client.organization.federation.rules.list(
    issuer_id="fdis_01ABCDEFabcdef0123456789XY"
)
for rule in rules:
    print(f"{rule.id}: {rule.name}")
```